**Building and sizing an evaluation dataset**

The evaluation dataset in a prompt evaluation (eval) workflow is the set of sample inputs merged into the prompt under test. There are two ways to produce it: assemble the records by hand, or generate them using Claude. Its size varies. The example in Claude Academy's course "Claude with Google Cloud's Vertex AI" starts with only three questions, while real-world evaluations might have tens, hundreds or even thousands of different records.